The conformance tests of Model Context Protocol (MCP) SEP-2243, created 2026-02-04, include four cases of special characters in the standard headers of the Streamable HTTP transport, the headers that mirror fields of the request body:

```text
my-tool-name
my_tool_name
file:///path/to/file%20name.txt
https://example.com/resource?id=123
```

The first two are tool names, one with hyphens and one with underscores. The last two are resource URIs, one with special characters and one with a query string. In all four the client sends the value as-is and the server accepts it. The SEP is Final; the current MCP specification is authoritative.